A key fingerprint, in Access Transparency log verification (beta, Compliance API), is the SHA-256 hash of a key's `public_key` after base64 decoding. Your verifier calculates it for each entry in the verifier key set it fetched. Two tests then decide whether the key stays: the verifier must support its algorithm, and the computed fingerprint must be listed in Anthropic's Published key fingerprints table. For each surviving key, also record the dates that the table gives.